**Setting up the OIDC provider in IAM for Claude Tag. Is `https://identity.anthropic.com` enough for the URL? And where do I find the thumbprint?**

The bare hostname isn't enough. Create the IAM OpenID Connect (OIDC) identity provider in the AWS account that owns the role, with these values:

- Provider URL: `https://identity.anthropic.com/agents`
- Audience: `sts.amazonaws.com`

The `/agents` path is required. If the provider is created with the bare hostname or with any other path, every Claude Tag sign-in fails later with an invalid-token or provider error from AWS.

As for the thumbprint, you can skip it. AWS verifies the provider's certificate itself, so you don't need to supply one.